**Taking the refund button away after it has been used**

An airline-lounge support agent may issue one refund per conversation. Once that happens, the developer removes the refund tool from the request's tools array so Claude cannot ask for it again. It works, but each removal invalidates the cached prefix of a long chat.

Mid-conversation tool changes on Claude Platform fit this case. They offer or withdraw tools partway through a conversation without changing the tools array, so the cached prefix stays valid. The cached prefix is the opening part of the prompt that prompt caching reuses to cut processing time and cost.

The agent therefore sends the same tools array on every request and withdraws the refund tool with a mid-conversation tool change after the first refund. The mechanism also runs the other way: a rebooking tool can be offered later in the chat without editing the array.